An administrator checking whether every shell command in Claude Code stays confined will find cases where one may not. A command can match an exclusion that the administrator or a developer configured. A developer can type a command directly, which most sessions leave unconfined. A session can start in an environment hosted by Anthropic without the dependencies that sandboxing needs. These cases are known as excluded commands (`excludedCommands` entries), typed commands (entered after `!`), and Anthropic-hosted sessions, and each can fall outside the limits of the organization's Bash sandboxing policy.